Someone looking for the SDK of the Model Context Protocol (MCP) is directed to the package `@modelcontextprotocol/sdk`. Documentation on MCP in Claude Code is found at docs.claude.com/en/docs/claude-code/mcp, and the protocol's official documentation at modelcontextprotocol.io. These three pointers are listed as external resources in mcp-integration, the plugin-dev skill that covers adding MCP servers to Claude Code plugins.